**What Anthropic says Claude on AWS is for**

Claude on AWS, in Anthropic's description, serves three purposes within a customer's AWS environment: giving a team a thinking partner, building agents, and shipping AI products to customers. Anthropic says it combines its frontier models, which are focused on safety, with the customer's own AWS account, billing, and procurement controls. According to Anthropic, it runs on AWS scale and uptime and is built for enterprise workloads.